With dozens of changes reaching production every day across multiple services, finding the one behind a bug is hard. Complex issues may also cross repositories and depend on how seemingly unrelated modifications interact. A thorough search of Git histories, pull request discussions and deployment logs for recent commits, dependency updates and configuration changes can still uncover the root cause. Anthropic makes both points about change review in its October 2025 article "Fix software bugs faster with Claude."